**Turning off limits in an Agent SDK session: when zero works**

Zero means "unlimited" for only one of the Claude Agent SDK's two caps. You can remove the turn limit either by omitting the option or by passing `0` to `max_turns` (Python) or `maxTurns` (TypeScript). Running with no spend limit requires leaving `max_budget_usd` / `maxBudgetUsd` unset, since a budget of `0` counts as an invalid amount: the CLI refuses it during startup, before the session can run at all.

```python
from claude_agent_sdk import ClaudeAgentOptions

# No turn limit; no spend cap because max_budget_usd is left unset
options = ClaudeAgentOptions(max_turns=0)
```